`/legal-hold` is a skill in the Litigation Counsel plugin (`litigation-legal`), which lives in Anthropic's GitHub repository anthropics/claude-for-legal. It issues, refreshes, releases or reports on legal holds, the notices that tell people to preserve material relevant to a dispute or investigation. Running it produces a draft hold notice as a .docx file, updates the `legal_hold` fields in the matter log `_log.yaml`, and calendars the next refresh.